**Why a shortened variable name yields no TRES report**

Abbreviating `$exportFormat` to `$ef` in a TRES Finance export query produces no report and no warning, and so does typing the values inline as literals. The cause is how the parameters are read: TRES Finance's BFF looks them up by name in `info.variable_values`. For that reason the tres-report-create skill in the TRES Finance plugin requires every export parameter to be a GraphQL variable carrying its exact name, such as `exportName` and `exportFormat`.